Ctrl+C is how you exit the chat view that the `ant` CLI opens for a Claude Managed Agents session, for example on a self-hosted server:

```bash
ant beta:sessions connect "$SESSION_ID"
```

Press it in the terminal where the chat is open. The keystroke takes you out of the chat and does nothing more, so the session identified by `SESSION_ID` keeps running after you leave.